**Triggered fan-out runs in the MCP Inspector**

A triggered fan-out run combines `--load-subscribe` with a tool or a scenario (a weighted mix of tools, resources and prompts). The MCP Inspector expects every successful call to update the subscribed resource exactly once. `--load-concurrency` must be `1`, because triggers go out one at a time so that each notification can be paired with the call that caused it. Delivery latency is counted from the start of that call.

```bash
mcp-inspector --cli https://example.com/mcp --method tools/call \
  --tool-name update_doc --tool-arg id=1 --load --load-requests 100 \
  --load-subscribe docs://1 --load-subscribers 50
```